**The Activity Feed covers both ways of changing Claude Tag**

The Activity Feed records events when Claude Tag changes, and those events are the same whether the change came from the Claude Tag API (beta, Claude Enterprise organizations only) or from claude.ai. One query of the feed therefore finds changes made in either place. The match has a few exceptions, and replacing a secret is one of them.